**How to list RBAC Groups with curl and move through the pages**

These steps apply to Claude Enterprise organizations, the only ones with access to the RBAC Groups API in the Claude API.

1. Put your API key in the `ANTHROPIC_API_KEY` environment variable. The request below passes it as a Bearer token in the `Authorization` header.

2. Send a GET request to the List RBAC Groups endpoint:

```bash
curl https://api.anthropic.com/v1/organizations/rbac_groups \
    -H 'anthropic-version: 2026-10-21' \
    -H "Authorization: Bearer $ANTHROPIC_API_KEY"
```

The `anthropic-version` header is an optional string, and this call sets it to `2026-10-21`.

3. Choose a page size if the default does not suit you. The optional `limit` query parameter controls how many items come back per page. Without it, the page size is `20`, and any value from `1` to `1000` is in range:

```bash
curl "https://api.anthropic.com/v1/organizations/rbac_groups?limit=100" \
    -H 'anthropic-version: 2026-10-21' \
    -H "Authorization: Bearer $ANTHROPIC_API_KEY"
```

4. Check `has_more` in the response. This boolean tells you whether more results exist in the page direction you requested.

5. When more results exist, copy the `next_page` token from the response and send it as the `page` query parameter in your next request. `page` is an optional string, and `next_page` is a string or null. Here the token is stored in a shell variable called `NEXT_PAGE`:

```bash
curl "https://api.anthropic.com/v1/organizations/rbac_groups?limit=100&page=$NEXT_PAGE" \
    -H 'anthropic-version: 2026-10-21' \
    -H "Authorization: Bearer $ANTHROPIC_API_KEY"
```

6. Repeat steps 4 and 5 with each new `next_page` token until `has_more` is false.